The `#claude-code` channel is a pre-launch item in the Claude Code communications kit. It should be created before the rollout announcement is sent and linked inside that message, which gives employees' questions one place to land. The kit pairs the channel with a second item: a named owner who looks after it for the first 48 hours. The stated reason is that unanswered launch-day questions kill momentum.